Extended Thinking is an option that a user can turn on when Claude works on a spreadsheet. With it enabled, Claude can develop sophisticated layouts and logic during multi-step tasks. In the Claude Academy use case on understanding and extending an inherited spreadsheet, Extended Thinking is listed as optional, unlike file creation, which has to be enabled for Claude to produce an extended file with working formulas.